**Q: Will Anthropic look the same in my logs whether it's touching our S3 bucket or our encryption key? We run Enterprise Frontier Safeguards on Claude Platform on AWS.**

No, AWS CloudTrail gives you a different identifier for each resource under Enterprise Frontier Safeguards (beta).

For the bucket, look at `AssumeRole` calls into the IAM roles your setup created. Each one should originate from the Anthropic AWS account named in your setup file; the files that the Claude Console provides name `804820989669`.

For a customer-managed key, inspect `userIdentity.invokedBy`. On every call that didn't come from your own team, it should read `aws-external-anthropic.amazonaws.com`, the AWS service principal your key policy allows.

Should either log reveal some other caller, contact your Anthropic account team.